`resumption_token_check_unavailable` is an HTTP 529 error from the Claude Messages API (`POST /v1/messages`, beta), reported in `error.details.error_code`. It concerns `resumption.token`, the token from a paused response that a request sends to continue that response. The error means that the server cannot check the token for a temporary reason. The token stays usable, so the correct handling is to send the same request again.